**Q: I assume Anthropic's Claude Code on Vertex AI webinar is all demos and skips login and configuration. Right?**

No, setup is one of its stated learning goals. The on-demand webinar "Ship Code Faster with Claude Code on Vertex AI", hosted on claude.com, covers getting Claude Code up and running on Google Cloud's Vertex AI. Three configuration topics are named in its description. The first is how the OAuth and API key authentication methods differ. The second is how environment variables behave across sessions. The third is how to avoid silent auth conflicts, with "auth" being short for authentication. The live demonstrations of coding tasks are part of the same webinar, alongside this setup material.